**Which Claude API endpoint shows how much my organization has used the Messages API over time? Is it current?**

The endpoint is Get Messages Usage Report, one of the Usage Report endpoints in the Claude API's beta organization reference. You call it with a GET request:

```
GET /v1/organizations/usage_report/messages
```

It returns a report of your organization's Messages API usage, aggregated into time buckets, meaning that usage is grouped by period of time. On your second question, the API reference labels this endpoint "[Legacy]". Its description reads: "[Legacy] Get a report of your organization's Messages API usage, aggregated into time buckets."